# Worked example: three tool-related objects in Claude Managed Agents

An agent in the beta Claude Managed Agents API can involve tools from the `agent_toolset_20260401` toolset, custom tools, and tools from an MCP (Model Context Protocol) server. One small object from each area is shown below, with illustrative values.

**A call to the `write` tool.** The input type is `BetaManagedAgentsAgentToolset20260401WriteInput`, made of two strings. `file_path` names the file, and `content` carries its full contents.

```json
{
  "file_path": "notes.txt",
  "content": "First line\nSecond line\n"
}
```

The tool writes the entire file and overwrites what was there, so after this call `notes.txt` holds only these two lines.

**The input schema of a custom tool.** `BetaManagedAgentsCustomToolInputSchema` is the JSON Schema for a custom tool's input parameters. Its `type` is `"object"`. Both `properties`, a map, and `required`, an array of strings, are optional and may be null.

```json
{
  "type": "object",
  "properties": { "city": { "type": "string" } },
  "required": ["city"]
}
```

**An MCP server in a response.** When the API returns a URL-based MCP server connection, it uses `BetaManagedAgentsMCPServerURLDefinition`, whose `type` is `"url"` and whose `name` and `url` are strings.

```json
{
  "type": "url",
  "name": "docs",
  "url": "https://example.com/mcp"
}
```

The schema and the server definition each carry a fixed `type` value, whereas the `write` input has no `type` field.